**Idle** is what a session's badge says in the console of a self-hosted Claude Managed Agents server while one of the agent's tool calls is waiting for you. The console is the server's browser interface for agents and sessions. During that wait, the tool call's card on the session's page offers two choices, **Approve** and **Deny**.